**Worked example: reading a cost table for a Claude Managed Agents coding agent**

From October 21 to 23, 2026, Anthropic ran 134 repository coding tasks on Claude Managed Agents. Three of the configurations gave these results:

| Configuration | Attempts passed | Cost per attempt | Cost per passed attempt |
| --- | --- | --- | --- |
| Claude Opus 5.5 alone, effort `medium` | 72.1% | $4.78 | $6.63 |
| Claude Opus 5.5 with Claude Haiku 5.5 subagents, both at `medium`, no added prompt | 68.8% | $3.35 | $4.86 |
| Claude Opus 5.5 alone, effort `low` | 63.0% | $1.84 | $2.92 |

**Rows one and three show effort.** The model stayed the same and only the effort level moved. Claude Opus 5.5 at `low` cost 62% less and passed 9.1 percentage points fewer attempts. Effort exists for this exchange of intelligence against latency and cost, made without changing models.

**Row two shows an orchestrator.** Here Claude Opus 5.5 directed subagents running on a second, cheaper model. Anthropic measured a second model in two shapes, the orchestrator and the advisor, and its webinar "Building on the Claude Platform" walks through both patterns.

**The dollar amounts come from tokens.** They are token costs in USD at list prices with 5-minute prompt caching, and they exclude session runtime. Since Claude pricing is per token, anyone repeating the calculation should look up each model's current rate at platform.claude.com/docs/en/about-claude/pricing.

**Averages do not limit a single run.** A mean of $4.78 does not stop one session from spending more. A session budget does, because it places a hard dollar cap on a Managed Agents session. The amount is written in cents: "500" caps the session at $5.